The name `AnthropicGoogleCloud` belongs to the SDK client that Python and TypeScript code uses for Claude Models on Google Cloud (Anthropic managed), which is the Claude API run by Anthropic and reached through your Google Cloud project. This client is in beta. It resolves your Google credentials, and it constructs the base URL for requests from your project, the location and your workspace ID. Other SDK languages give the client a different name, such as `AnthropicGoogleCloudClient` in C#.